**Questions and answers: trusting and watching agents, according to Anthropic**

*How many layers does Anthropic say it uses to secure its agents?*

Three, according to the page for its webinar "How Anthropic secures its agents." The first is the model together with its safeguards. The second is the set of controls that the user runs. The third is monitoring. Anthropic describes these layers as stacked.

*How should a team come to trust a new automated reviewer?*

The webinar's heading for this topic is "Earn trust in automation," and it recommends three measures. A new reviewer is piloted in shadow mode, a trial in which it runs beside the existing process before the team depends on it. It is also red-teamed, which means testing it as an adversary would. Its approvals are sampled as well.

*Which agent actions should be recorded?*

All of them. Under "See what your agents do," the recommendation is to send every agent action to the organization's SIEM. The abbreviation stands for security information and event management, a system that gathers security events in one place.

*What should a security team do when an agent behaves unusually?*

Anthropic's webinar recommends treating unusual agent behavior as insider risk, the category of risk that comes from inside an organization.